**Telling whether an asset-comps run has finished**

A finished run of the asset-comps skill (from the anthropics/life-sciences GitHub repository) leaves this record behind:

```json
{
  "complete": true,
  "output_file": "competitive_map.md",
  "current_phase": "synthesis",
  "iteration_notes": "[the notes so far, with this phase's added]"
}
```

An unfinished run shows `complete: false` and `output_file: null` instead, with `current_phase` holding a value such as "enumeration". This status is kept in `progress.json`, the loop-control file that the skill marks as required and has Claude rewrite after each phase or revision.